**Q: Our PR clearly has an open redirect, but the Claude Code Security Reviewer didn't mention it. Is it broken?**

Probably not. The Claude Code Security Reviewer, the GitHub Action in the anthropics/claude-code-security-review repository, automatically drops findings that are low-impact or prone to being false positives so that its output focuses on high-impact vulnerabilities. Open redirect vulnerabilities are one of the excluded categories. The other listed exclusions are Denial of Service vulnerabilities, rate limiting concerns, memory/CPU exhaustion issues, and generic input validation without proven impact. A missing comment about any of these can therefore come from the filter and does not show that the code is free of that issue. The filtering can be tuned if your project's security goals include these categories.